A contractor building a desktop meeting recorder adds a callback to her listener class, marks it as replacing the parent's version, and the compiler answers that it replaces nothing. The full message reads:

```
Error C3668: method with override specifier 'override' did not override any base class methods
```

The Windows Meeting SDK build-errors guide in the Zoom plugin, a partner-built Claude plugin in Anthropic's knowledge-work-plugins repository, gives two causes for C3668. Either her method signature does not exactly match the one in the base class, or the method does not exist in the Zoom SDK interface at all. The second case usually comes from conditional compilation, where the SDK header includes a method only when a preprocessor symbol such as `WIN32` is defined. She should compare her signature with the SDK header and check whether an `#if` surrounds the original.